Claude Models on Google Cloud (Anthropic managed) authenticates with Google Cloud credentials. It is one example of a general rule: calling Claude through a cloud platform's own endpoint takes that platform's credentials. The setup steps for Workload Identity Federation, which exchanges an identity provider's JWT for a short-lived Anthropic access token, are meant for a different case, namely workloads that call the Claude API directly.